On call for a public aquarium's feeding-schedule assistant, a Python developer wants a quick terminal printout: which jobs belong to this one agent, and what state is each in?

Claude Managed Agents (beta) calls these jobs sessions, and the Python SDK lists them with `client.beta.sessions.list`. The `agent_id` argument restricts results to one agent, `limit` sets the page size, and `.data` holds the sessions on the returned page.

```python
page = client.beta.sessions.list(limit=1, agent_id=agent.id)
for listed_session in page.data:
    print(f"{listed_session.id}: {listed_session.status}")
```

With `limit=1`, this prints at most one session, because `.data` covers the current page only. The status is `idle`, `running`, `rescheduling` or `terminated`. A script that only moves forward through the list can iterate the page object directly, as in `for listed_session in page:`, without handling the `next_page` cursor by hand.